**bedrock-runtime + Haiku 4.5: prompt length before sending?**

*Need input size up front. Possible? Which API?*

Yes. On Amazon Bedrock (bedrock-runtime), Claude's token counting, which tells you how many tokens a message holds before you send it, is available through Amazon Bedrock's `CountTokens` API. Claude Haiku 4.5 is covered.

Check the model list before you extend this to the rest of your stack, because bedrock-runtime covers exactly four models for token counting:

- Claude Haiku 4.5
- Claude Sonnet 4.6
- Claude Opus 4.5
- Claude Opus 4.6

Other Claude models, such as Claude Haiku 5.5 or Claude Opus 4.7, are not on that list. The four-model limit belongs to bedrock-runtime specifically; the separately listed Amazon Bedrock platform supports token counting on all models.